List Spend Limits (`GET /v1/organizations/spend_limits`), a beta endpoint of the Claude API, sorts a Claude Console organization's limits with the newest first. The list includes any `usage_tier` limit, which is read-only. For Claude Console organizations, listing limits is in an early access preview, and the way to request access is to contact the Anthropic account team. Requests must send `spend-limit-reads-2026-09-26` in the `anthropic-beta` header.